Priya runs operations at a small analytics firm. Last week she asked a new colleague to join the company's organization, saved the invitation's ID in a ticket, and now wants to look at that one record again without digging through anything else.

The Claude API has an endpoint for exactly this lookup. Get Invite, documented in the beta organization part of the Claude API reference, retrieves a single organization invite by its ID. The method is GET and the path is:

```
GET /v1/organizations/invites/{invite_id}
```

Priya replaces `{invite_id}` with the ID from her ticket and sends the request to `https://api.anthropic.com`. Because the endpoint addresses one invite at a time, the ID she saved is what selects the record. She should keep in mind that the endpoint belongs to the beta organization API.